Requesting `billing:attribution offline_access` in a fresh approval is what gives own tokens to a customer who had approved only the deprecated `org:billing_attribution` scope. This applies to Linked billing, in beta under Claude Platform OAuth. Two things must be ready before the customer approves again. The app's **Permissions** tab needs `billing:attribution` and **Offline access** turned on, and the app needs a default workspace, where requests with a customer's own access token run. Leave the deprecated scope out of the request, because combining them gets `invalid_scope`.